Four charts are treated as critical to the valuation and financial analysis parts of the research report and cannot be left out. Revenue by product appears as a stacked area (chart_03), revenue by geography as a stacked bar (chart_04), DCF (discounted cash flow) sensitivity as a heatmap (chart_28), and the valuation football field as chart_32. They sit within a minimum of 25 required charts, to which 1-10 optional charts may be added, up to 35 in all. These counts come from Task 4 of Anthropic's initiating-coverage skill in `anthropics/financial-services`.